`message.usage` on a Claude API response holds the usage statistics for the call: how many input tokens and output tokens it used. The Python ticket routing evaluation stores this value and returns it with the classification results, so that cost per classification can be calculated. Here `message` is the response from `client.messages.create`.

```python
usage = message.usage
```